# How to bring up a self-hosted Managed Agents worker on Linux

These steps use the Claude API and the `ant` CLI to run one always-on environment worker, the process that serves sessions queued on a self-hosted Claude Managed Agents environment (beta).

**1. Check the host.** It needs Bash at exactly `/bin/bash`. The only network access that the worker requires is outbound HTTPS.

**2. Create the environment.** With the Python SDK on your own machine:

```python
client = anthropic.Anthropic()

environment = client.beta.environments.create(
    name="self-hosted", config={"type": "self_hosted"}
)
print(environment.id)
```

The Claude Console does the same job: open `platform.claude.com/environments`, click **Create environment**, and pick **Self-hosted** under **Hosting**.

**3. Generate an environment key.** This credential authenticates the worker to its queue. Only the Console can issue it, including for environments made through the API. Open the environment, click **Generate environment key**, then export both values on the worker host:

```bash
export ANTHROPIC_ENVIRONMENT_KEY="sk-ant-oat01-..."
export ANTHROPIC_ENVIRONMENT_ID="env_..."
```

**4. Install the CLI on the worker host.**

```bash
curl -fsSL https://platform.claude.com/install/ant.sh | sh
ant --version
```

That curl command covers macOS, Linux and WSL. An alternative is `go install github.com/anthropics/anthropic-cli/v2/cmd/ant@latest`, which needs Go 1.26.11 or later and `$(go env GOPATH)/bin` on your `PATH`. On macOS, `brew install anthropics/tap/ant` also works.

**5. Start polling.** Create the working directory first. On Linux, use `/workspace`, the location where Anthropic's cloud sandboxes keep skills and repositories.

```bash
sudo mkdir -p /workspace && sudo chown "$USER" /workspace
ant beta:worker poll --workdir /workspace
```

The worker picks up the two exported variables and keeps polling until you stop it. If you omit `--workdir`, it works in the current directory.